A product engineer at a property rental platform is stuck between two designs. Being notified by the listings provider gives fresh data but more to build. Asking the provider at intervals is easier but slower. She wonders whether she has to pick only one.

She does not. Anthropic's API integration guide, "How to integrate APIs seamlessly" (October 27, 2025), says Claude can analyze a specific use case and its API constraints to recommend the approach that fits the requirements. The recommendation may be webhooks (the provider pushes updates), polling (her code requests them), or a hybrid strategy that combines both methods.

Because the guide says the choice depends on latency requirements, data volume and infrastructure constraints, she describes those to Claude along with the provider's API constraints and asks which approach fits.